**A colleague told me that Zoom Calendar availability lookups (freebusy) share a scope with listing events, and that colors are separate. Is that correct?**

Your colleague is right on both counts. The Zoom plugin's granular OAuth scopes reference, in Anthropic's knowledge-work-plugins repository, lists the endpoint that queries freebusy information for a set of calendars under `calendar:read:list_events` or `calendar:read:list_events:admin`. Those are the same two scopes that it gives for listing events on a calendar, so freebusy has no dedicated scope name in that reference. Colors are listed separately: the endpoint that gets the color definitions for calendars and events uses `calendar:read:color` or `calendar:read:color:admin`.